A managing director at an investment bank is wary of letting software touch a client pitch the night before a meeting. His question is simple: at what point does anything actually change, and does he get a say first?

In the deck-refresh skill, part of the pitch-agent plugin in Anthropic's anthropics/financial-services repository, updating numbers in a presentation follows four phases:

1. Get the data.
2. Read everything, find everything.
3. Present the plan, get approval.
4. Execute, preserve, report.

Phase 3 is an approval gate. The skill instructs Claude, "Don't edit until the user has seen the plan." The first two phases gather the new figures and locate every place the old ones appear, so they leave the deck untouched. Edits begin only in Phase 4, after the director has reviewed the list of proposed changes and approved it.